Which words belong on a listing for crocheted pumpkins as Halloween gets closer? Lena, who sells them on Etsy, has been guessing, and she would also like some sense of how often each phrase is searched.

Her question is the job of `season-keywords`, one of the skills in the Seasonal Planner for Etsy plugin in the Claude marketplace. It finds Etsy keywords for a holiday or season that fit a product, and it is meant for requests about Christmas, Valentine's Day, Mother's Day, Halloween or another season. One condition applies to the numbers Lena wants: estimated searches come with the keywords when she is signed in. Those figures are estimates. She can ask Claude for Halloween keywords that fit her crocheted pumpkins.